One Claude agent at a catering company drafts menus, prices ingredients and plans staffing for every event. The developer has started splitting the job into three scripts, with glue code that passes text from one to the next.

Claude Managed Agents supports multi-agent orchestration, which means several agents working together on a task. It covers three areas that match what the glue code is attempting. Composition patterns are the ways of arranging agents in relation to each other. Sub-agent invocation is how an agent calls on another agent for part of the work. Result handoff is how the outcome of that work gets passed along.

For the caterer, an event-planning agent could invoke sub-agents for menus, pricing and staffing, with result handoff carrying their findings.